**File was reformatted, and now Claude's target text is gone**

*A formatter ran on save between Claude viewing my file and sending `str_replace`. The `old_str` no longer occurs anywhere. How should my text editor tool handler respond?*

Report it as an error. When a `str_replace` command from `str_replace_based_edit_tool` matches no text in the file, your application answers with a `tool_result` block that has `"is_error": true` and a message explaining what happened:

```json
{
  "role": "user",
  "content": [
    {
      "type": "tool_result",
      "tool_use_id": "toolu_01A09q90qw90lq917835lq9",
      "content": "Error: No match found for replacement. Please check your text and try again.",
      "is_error": true
    }
  ]
}
```

That wording is an example, and a similar message works. The command requires an exact match for the text being replaced, which is why reformatting that changes the text can bring the count to zero. Send this user-role message in your next Messages API request.